**Avoiding strawman opposition when rehearsing a debate with Claude**

To practice against the other side's best case instead of weak strawman versions of it, a person can state that preference outright when asking Claude for a practice tool. The request can call for the strongest possible opponent and for a challenge that is genuinely tough. This wording belongs in the prompt that asks Claude to create the debate practice artifact, the interactive tool where the rehearsal takes place.